**Q: When Claude Tag does something from a channel, is it acting as me or as itself?**

That depends on which of two kinds of access it is using.

The first is the team's connections, the tools linked to the channel for everyone. In those, Claude has its own account and acts as itself, which lets the team see who did what.

The second is your personal connectors, the tools set up in your own Claude account, which Claude can use where the feature is available to your organization. In those, Claude acts under your name and only for you. A ticket updated through a team connection appears under Claude's account, while an event added through your personal calendar connector is done under your name.